Wallet, IAM-DB-Token and API-key are the three ways of authenticating to ALH, ADW and ATP, the members of the Oracle Autonomous Database family, that one Claude Code plugin's listing says its connector skills support. These skills for Spark on Oracle AI Data Platform Workbench ship in the plugin Oracle AI Data Platform Workbench Spark Connectors.